An administrator who wants to let a developer call the Claude API in a workspace on Claude Models on Google Cloud (Anthropic managed) or Claude Platform on AWS doesn't add that developer as a workspace member. Roles such as Workspace Developer or Workspace Admin aren't assigned there either, not even through the Claude Console. The permission comes from the cloud provider's own identity and access management system, known as IAM.